**Q: Our gateway throws the odd 529 overnight. Do scheduled tasks in Claude Desktop just fail, or do they try again? We're on a third-party (3P) deployment.**

They retry. For third-party deployments, Claude Desktop v5.1231.0 (2026-11-10) changed scheduled tasks to retry a run that fails on a server error from your provider or gateway, such as 500 or 529, before Claude responds. The retries have a limit: they end six hours after the first failure. The same release also made sign-ins sturdier, so that one refused token renewal no longer ends a sign-in through your gateway or identity provider.